**Q: My manager thinks moving from Claude Sonnet 4.6 to Claude Sonnet 5.6 will raise our per-token prices, since newer usually costs more. What actually changes?**

The listed per-token prices go down. Here is how the two compare, with prices per million tokens:

| | Claude Sonnet 4.6 | Claude Sonnet 5.6 |
| :--- | :--- | :--- |
| Input / output price | $3 / $15 | $2 / $10 |
| Reliable knowledge cutoff | Aug 2025 | Oct 2026 |
| Thinking | Adaptive (extended deprecated) | Adaptive (always on) |
| Context window | 1M | 1M |
| Max output | 128K | 128K |

Adaptive thinking means the model decides how much to think, steered by the effort parameter, and on Claude Sonnet 5.6 it is always on. The 128K output figure is the synchronous Messages API limit for both models.